Stream-of-consciousness writing, pointers to team channels or threads, and links to shared documents are three ways a user can hand context to Claude, and none of it needs to be organized. What Claude asks for ranges from stakeholder concerns, timeline pressures and technical architecture or dependencies to project background, related discussions or documents, the reasons alternative solutions aren't being used, and organizational matters such as team dynamics, past incidents and politics. This step, which comes after the initial questions, is the info dump in the doc-coauthoring skill from Anthropic's anthropics/skills repository.